After merging with another agency, a real-estate marketing firm inherits a pile of Claude API keys. The new lead developer has been messaging former owners one by one to ask which model each integration calls.

Claude Console can answer that with a usage audit:

1. Open the Usage page at platform.claude.com/spending/api-usage.
2. Click **Export**.
3. Review the downloaded CSV, which breaks usage down by API key and model.

Filtering the CSV for deprecated model IDs, meaning models that still function but are no longer recommended, reveals which keys are still sending them traffic. If `claude-opus-4-5-20251101` appears beside the key for the listing-description service, that service moves to the top of the update queue, ahead of the model's January 22, 2027 retirement on the Claude API.